Every Monday a real estate agency welcomes new agents, and every Friday a few leave. Grace, who maintains the agency's onboarding scripts, wants each newcomer to get a direct line automatically and each leaver's line to be released. In the Zoom Phone API, both steps use paths that begin with the user.

```
POST   /phone/users/{userId}/phone_numbers
DELETE /phone/users/{userId}/phone_numbers/{phoneNumberId}
```

On Monday her script calls the POST operation, `assignPhoneNumber`, which assigns a phone number to the user named by `userId`. On Friday it calls the DELETE operation, `UnassignPhoneNumber`, which unassigns a phone number and needs both `userId` and `phoneNumberId` in the path. The Zoom Phone reference of the Zoom plugin in Anthropic's knowledge-work-plugins repository lists the pair under Phone Numbers, not under Users, with the base URL `https://api.zoom.us/v2`.